**Q: Which part of Claude's Zscaler plugin tells me which apps are degraded?**

Use the `zdx-analyze-application-health` skill. It analyzes the health of one or more monitored applications across the organization, drawing on data from ZDX, Zscaler's digital experience product. The skill works from ZDX scores, metrics and breakdowns of affected users, and it identifies which applications are degraded. The Zscaler plugin also has a slash command for this area:

```
/app-health
```

Its description in the Claude marketplace reads: "Analyze application health across the organization using ZDX scores and metrics."